**When the IDs and the cloud don't line up**

Three values on the **Microsoft 365** card of the Claude for Government Config page have to point to the same Entra application: **Client ID**, **Tenant ID**, and **Azure cloud**. A wrong ID, or a cloud other than the one holding the registration, leaves no matching application, and sign-in from Claude Desktop fails with `AADSTS700016`. The application's Overview page is the reference for both IDs. For the cloud, Microsoft 365 GCC uses **Commercial**, while GCC High and DoD tenants use the Azure Government cloud and select their matching value.